**Our invoice extractor seeded Claude's reply with the start of a JSON object. What replaces that, and can a status field be held to three values?**

Use structured outputs, the Claude API feature that makes the response follow a JSON schema you supply. It is the alternative whenever a prefill (text in a final `assistant` message) existed to get schema-following JSON. End `messages` with a `user` message instead, because models other than Claude 4.5 and earlier reject a prefill with a 400 error.

For the status field, put an `enum` in the schema listing your options, such as `paid`, `due`, and `overdue`. The value is then limited to those options. One exception applies: on Claude 5.5 and earlier models, that limit doesn't cover capitalization, so account for letter case when your code compares the value.